A founder named Priya is deciding whether one add-on could cover several jobs at her startup: watching accounts, sizing a market, sharing reports, moving over old tables, building ad audiences and answering revenue questions. She wants the actual list of what comes with it.

On its Claude marketplace page, the Deepline plugin shows the skills it includes under "What's included." Among them are account-signals, build-tam, build-view, clay-to-deepline, deepline-ads-audiences and deepline-analytics. Each lines up with one of her jobs: account-signals watches a list of companies, build-tam builds a Total Addressable Market list, build-view shares results at a fixed URL, clay-to-deepline migrates tables and workflows, deepline-ads-audiences creates ad audiences from a customer list, and deepline-analytics handles business and warehouse questions.